In Python, calling `runner.append_messages(message, tool_results)` on the Claude SDK tool runner (beta) does not prevent the tool function from running, and `runner.PushMessages(...)` in C# behaves the same way. Go's `AppendMessages` does not take control at all. All three languages need the approval gate inside the function. Java, PHP, Ruby and TypeScript can deny a call from the loop: look at the tool call in the yielded message, supply the assistant message and one `tool_result` per call, and cap the turns. This move is called a take-over.